Imagine three bundle IDs registered together for App Attest access to Claude, and one of those apps is compromised. Cutting it off cuts off all three: tokens already issued are revoked, and no device can get a new one. The step can't be reversed, so any app that should keep working needs a fresh app integration and an update carrying its client ID. For apps using `.appAttest` in Claude for Foundation Models (beta, Swift), this step is revoking the app integration in the Claude Console.